**Mine and Validate compared in the On-Call Kit**

Two of the five setup phases in Anthropic's On-Call Kit (anthropics/oncall-kit, a reference implementation that is not maintained) work from a team's past incidents. Mine uses them to write playbooks, and Validate uses a separate set to test those playbooks.

| | Phase 1: Mine | Phase 3: Validate |
|---|---|---|
| Input | The last 30–90 days of resolved incidents: pager history, alert-channel threads, postmortems | 5–10 held-out past incidents |
| Work | Cluster incidents into failure classes and draft one reference file per class | Replay each incident blind against the drafts and grade it ✅/⚠️/❌/🚫 in a fresh context |
| Output | Draft `skills/triage/references/*.md`, a seeded `lessons.md`, a routing tree in `ONCALL.md` | A grading table |
| Gate | A human reviews every draft | ≥70% ✅+⚠️ and zero 🚫 (harmful answers), or return to Mine |

The holdouts link the two phases. They are set aside during Mine and kept out of drafting, which is what makes the later replay an unseen test.

Mine signals uncertainty through labels. Low-confidence entries stay marked, and drafts carry provenance tags that state how many incidents support each claim. The proposed routing tree draws on CODEOWNERS together with who actually responded to incidents. Before reading, the phase sends a scope-consent message naming exactly which sources it will read, and it honors exclusions. Its closing deliverables also include an alert-coverage report and any routing conflicts or bus-factor findings. All of Mine's results are proposals, with nothing installed.

Validate measures reliability with a numeric bar, and one harmful answer fails the gate whatever the percentage. Its grading table has a second use, as the thing to show teammates who ask whether the kit is worth adopting.